An on-call engineer at a travel booking company is tired of learning about a bad agent release from morning complaints, hours after it went out. She wants broken or hijacked versions pulled back before anyone has to wake up.

Automated rollback with health checks addresses this. It is the Enterprise-tier recovery capability in Anthropic's "Zero Trust for AI agents" guide, Enterprise being the tier that the guide says most organizations with significant deployments should target.

The implementation has three parts. Automated deployment verifies agent health. The system rolls back automatically, restoring an earlier version, when health checks fail. Deployment history is maintained so that reversion is rapid.

The guide's argument for it is that automation removes human reaction time from the equation, catching compromised or failing agents before operators even notice. It builds on the Foundation tier's documented and tested rollback procedures.